**Worked example: the life of an RBAC group in the Anthropic Go SDK**

An administrator needs a temporary RBAC (role-based access control) group for a project team and scripts it with anthropic-sdk-go. Below, `client` is the SDK client, `ctx` is a context, `groupID` and `userID` are strings, and each `...Params` variable is assumed to be filled in already.

```go
// newParams: anthropic.OrganizationRBACGroupNewParams
group, err := client.Organization.RBACGroups.New(ctx, newParams)

// listParams: anthropic.OrganizationRBACGroupListParams
groups, err := client.Organization.RBACGroups.List(ctx, listParams)

// addParams: anthropic.OrganizationRBACGroupMemberAddParams
member, err := client.Organization.RBACGroups.Members.Add(ctx, groupID, addParams)

// memberParams: anthropic.OrganizationRBACGroupMemberListParams
members, err := client.Organization.RBACGroups.Members.List(ctx, groupID, memberParams)

// updateParams: anthropic.OrganizationRBACGroupUpdateParams
group, err = client.Organization.RBACGroups.Update(ctx, groupID, updateParams)
group, err = client.Organization.RBACGroups.Get(ctx, groupID)

// removeParams: anthropic.OrganizationRBACGroupMemberRemoveParams
removed, err := client.Organization.RBACGroups.Members.Remove(ctx, userID, removeParams)

deleted, err := client.Organization.RBACGroups.Delete(ctx, groupID)
```

Creation and listing share the path /v1/organizations/rbac_groups. `New` POSTs to it and returns `*anthropic.RBACGroup`; `List` sends a GET and returns the page type `*pagination.PageCursor[anthropic.RBACGroup]`.

Membership works at /v1/organizations/rbac_groups/{rbac_group_id}/members. A POST from `Members.Add` yields `*anthropic.RBACGroupMember`, and a GET from `Members.List` yields `*pagination.PageCursor[anthropic.RBACGroupMember]`.

The group itself is addressed at /v1/organizations/rbac_groups/{rbac_group_id}. `Update` uses POST there and `Get` uses GET, and both return `*anthropic.RBACGroup`, which is why the example reuses the `group` variable. `Delete` uses DELETE and returns `*anthropic.DeletedRBACGroup`.

`Members.Remove` is the one call above that receives `userID`. It sends DELETE /v1/organizations/rbac_groups/{rbac_group_id}/members/{user_id} and returns `*anthropic.DeletedRBACGroupMember`. Its string argument identifies the user, whereas `Members.Add` and `Members.List` take the group's ID in that position.